**I plan to pick a parser from the file extension in an Inference hooks file frame. Has Anthropic already validated the file by then?**

No. The file in `content.data` is what the caller sent, unchecked. It can be malformed or built specifically to harm a parser, so your AI security server should treat it as hostile input.

The metadata is untrusted too. The caller can choose `file_name` and can influence `media_type` and `size_bytes`, and none of the three has to match the actual file. Anthropic can also clean or shorten `file_name`. A file called `q2-report.docx` may therefore be something other than a Word document, so the extension isn't a safe basis for choosing a parser. File frames are part of file checks, a beta feature of Inference hooks for Claude Enterprise organizations.